**Version and key headers when deleting a Code Artifact**

A request that permanently deletes a Code Artifact through the Claude Compliance API carries a version string such as `2026-10-21` in a header named `anthropic-version`. A second string header, `x-api-key`, may be left out because it is marked optional. Both headers belong to the Delete Code Artifact endpoint, `DELETE /v1/compliance/apps/code/artifacts/{artifact_id}`, whose deletion cannot be undone.